**Q: Got working OAuth for my Zoom App. What does the request for the "open in Zoom" link look like in code?**

That link is called a deeplink. The sample in the partner-built Zoom plugin's Zoom Apps architecture reference (Anthropic's knowledge-work-plugins repository) fetches it on the backend after the token exchange:

```javascript
const response = await fetch('https://api.zoom.us/v2/zoomapp/deeplink', {
  method: 'POST',
  headers: {
    'Authorization': `Bearer ${accessToken}`,
    'Content-Type': 'application/json'
  },
  body: JSON.stringify({ action: '' })
});

const { deeplink } = await response.json();
res.redirect(deeplink);
```

It sends a POST with the access token as a bearer token and a JSON body whose `action` is an empty string. The response's `deeplink` field holds a URL like `zoommtg://zoom.us/...` or similar, and `res.redirect(deeplink)` sends the user there.